**Q: Two of the three early-removal conditions fit our setup. Close enough to take down the first install ahead of time? We're changing the certificate option on a Claude Enterprise MCP tunnel.**

No, a single failed condition means that you skip early removal. The first install is removed before the second is set up only when all of these are true:

- The second install needs a certificate authority (CA) that isn't on the tunnel yet.
- Another install uses the tunnel's second CA.
- No other install, except added hosts, shares the first install's CA.

With only two met, leave the first install in place and set up the second. You remove the first one later, after the second install passes the setup page's tool call test.